**Q: Say my team really does think the shared agent's system prompt needs a new line. How do we ask for it under the single-agent-loop-kit's contributing template, and will we get it?**

Open a request and include the failing eval task that motivates the change. That is the procedure in the `CONTRIBUTING-skills.md` template from anthropics/single-agent-loop-kit, where the central agent team owns the system prompt and nobody else edits it. Your new line may not be the outcome. The central team first tries to fix the failing task another way: with a skill, with a tool result, or with a deletion. The template states its position plainly: "New sentences in the system prompt are the last resort."